**Why an admin credential fails on Claude Managed Agents resources in Terraform**

Admin-level credentials aren't the right ones for setting up Claude Managed Agents through the Anthropic Terraform provider on the Claude API. An Admin API key isn't accepted for agents, environments, vaults and the other Managed Agents resources. Signing in with `--scope org:admin` doesn't help either, because that option replaces the default login scopes these resources rely on. Three credentials do work: a login that keeps its default scopes, a Developer API key scoped to a workspace, and a federation profile whose rule carries `workspace:developer`, the only federation scope that works here.